A developer who wants a different Claude-connected gadget than Anthropic's example desk pet is asked to fork the code and build that device, leaving the original project in its current shape. The maintainers' stated preference is that people create what they actually want instead of reshaping the example to fit. This guidance comes from the CONTRIBUTING.md of the GitHub repository anthropics/claude-desktop-buddy, which sums it up as "The best contribution is a fork."